Every Monday, the bookkeeping assistant at a freelance design collective asks again which expense categories each member uses, because nothing carries over from the previous week. Its developer pastes an ever-growing notes file into each prompt and wants to stop.

Claude's memory tool replaces that workaround. It gives Claude a directory of files that persist between conversations, and Claude reads them on demand instead of having everything loaded up front. The tool is offered through the Messages API with the status "Available" for all models, so the developer can keep `claude-sonnet-5-5` today and move to `claude-opus-5-5` later without losing access.

To use it, the developer sends `/v1/messages` requests with the `memory` tool. The tool is client-side: the application runs each requested file operation under `/memories` and returns the outcome in a `tool_result` block.